**Namespacing slash commands in the plugin-dev marketplace guide**

The `marketplace-considerations.md` reference belongs to the command-development skill of the plugin-dev plugin, in Anthropic's anthropics/claude-plugins-official repository. It advises authors who distribute Claude Code slash commands to namespace them so that their names do not collide with commands from other plugins. It lists three naming approaches: a plugin prefix, a category, or a verb-noun pair. Its template settles on the plugin-name prefix.

```markdown
Alternative naming approaches:
- Use plugin prefix: /plugin-command
- Use category: /category-command
- Use verb-noun: /verb-noun

Chosen approach: plugin-name prefix
Reasoning: Clearest ownership, least likely to conflict
```